Project instructions in Claude Code Projects (public beta) are text sent to each new thread and to Claude in the project conversation. They act as the brief that every new thread, one of the parallel sessions Claude starts per task, begins from. To edit them, click the gear in the project header to open **Project settings**, then go to **General > Project instructions**. You can also ask Claude to change them for you.